Piping credential settings into the `ant` CLI through standard input carries a risk: certain releases discard `scope` and say nothing. When adding a `wag` credential to a Claude Managed Agents vault for workload authorization grants (Claude API beta, available by request), give the settings on the command line through `--auth`, where `<vault_id>` is your vault's ID:

```bash
ant beta:vaults:credentials create --vault-id <vault_id> --display-name Tickets --auth '{type: wag, mcp_server_url: "https://mcp.example.com/mcp", scope: "tickets:read"}'
```